Before upgrading packages on a veterinary clinic's C# knowledge tool, a developer notices that the code which sends breed care guides to Claude still attaches a beta header, `files-api-2025-04-14`, to its requests. She wonders whether that line is still needed.

It is not. The Claude Files API, which stores an uploaded file so that messages can point to it by ID, is out of beta. In the Anthropic C# SDK it is reached through `client.Files`, with no beta header. That route needs SDK version 12.41.0 or later, so she checks the installed version first and then migrates the older code off the header.

```csharp
AnthropicClient client = new();

FileMetadata meta = await client.Files.Upload(new FileUploadParams
{
    File = new BinaryContent
    {
        Stream = File.OpenRead("care-guide.pdf"),
        FileName = "care-guide.pdf",
        ContentType = new("application/pdf"),
    },
});
```